**One agent ID, many immutable versions**

In Claude Managed Agents, an agent's ID stays the same however often its prompt changes. What moves is the version number: every update adds a new version, and existing versions are immutable. Numbering starts at 1 with no opt-in, because the Python SDK call `client.beta.agents.create` hands back version 1 automatically.

```python
agent = client.beta.agents.create(name="ticket-triage", model=MODEL, system=V1_SYSTEM)
AGENT_ID = agent.id
print(f"agent={AGENT_ID} v{agent.version}")  # ends in v1
```

Here `client` is an `Anthropic()` client, `MODEL` is a model name such as `claude-sonnet-5-5`, and `V1_SYSTEM` is the system prompt string.